The review table of clinical-note-extract, a skill in the healthcare plugin of Anthropic's anthropics/healthcare repository, has one row for each schema variable, meaning each item the skill was asked to extract from a clinical note. Rows follow schema order. Its five columns are variable, value, assertion, span and status, where the span is the verbatim text from the note. One row from the skill's sample table:

```
| variable | value | assertion | span | status |
|---|---|---|---|---|
| home_o2 | true | present | "on 2L home O2" | ✓ |
```